**"Via Thomson Reuters" and the citation requirement**

The phrase "via Thomson Reuters" in a Claude Cowork legal research memo prompt names where to look. It routes the search to authoritative content, making the citations verifiable instead of merely plausible. A second instruction, "Cite every proposition to the source you relied on," forces the memo to show its work, so an unsupported sentence can be spotted at a glance.